**Worked example: reading a remote session record**

A Claude Enterprise organization calls the Compliance API's remote session list, `GET /v1/compliance/apps/sessions/remote`, and receives this entry (some fields omitted):

```json
{
  "id": "cse_01TkNpRsUvWxYzAbCdEfGhJ4",
  "user": {
    "id": "user_01WxYzAbCdEfGhJkMnPqRsTu",
    "email_address": "user@example.com"
  },
  "agent_id": null,
  "started_by_user": null,
  "status": "archived",
  "product_surface": "cowork_remote",
  "claude_project_id": null,
  "scheduled_task_id": "trig_01HnRsTuVwXyZaBcDeFgHjK7"
}
```

The owner is a user. Ownership goes to a user or to an agent and never to both, and on user-owned sessions `agent_id` and `started_by_user` are both `null`. The `email_address` would be `null` if the owner were no longer a member of any organization the key can read.

The value `cowork_remote` means Cowork in the cloud, which covers sessions begun on claude.ai web or mobile as well as cloud runs of scheduled tasks. The other named values are `claude_tag` (Claude Tag, started in Slack) and `claude_projects` (the new projects experience), and the field may also be `null`.

Here `scheduled_task_id`, with its `trig_` prefix, identifies the task whose run started the session. That task might have ceased to exist. No session field gives its name or schedule, and the list cannot be filtered by this ID. A `null` value would mean only that no task is recorded, even if one started or ran in the session. A later run that continues this session leaves the ID unchanged.

Finally, `claude_project_id` is `null` when a session is outside any project. A project session carries an ID prefixed `claude_proj_`, or `chan_` in the new projects experience, where a session left over after its project's deletion can also show `null`.